**When a customer's Linked billing connection ID changes after approval**

A different connection ID in the code exchange response means that the old connection is gone, and its OAuth tokens ended with it. Replace your stored ID and tokens with the ones just returned. For an already linked customer in Linked billing, the beta Claude Platform feature that bills Claude API requests to a customer's Claude organization, this replacement is triggered by approving different scopes. One such case is moving from `billing:attribution` to `billing:attribution offline_access`.